`sandbox.network.strictAllowlist`, the Claude Code setting that denies sandboxed commands access to hosts outside the allowlist, is read from three sources: user settings (`~/.claude/settings.json`), managed settings deployed by an organization, and `--settings`. A repository can't turn it on or off. When any of the honored sources sets the key to `true`, it stays on.